A network engineer at a logistics company gets a forwarded email: a colleague at a sister company has shared their firewall rules for Claude Desktop, and management wants the same rules pasted in by Friday. The sister company runs inference on Microsoft Foundry, while the logistics company uses Amazon Bedrock.

Copying the rules won't work. Devices that run Claude Desktop on third-party (3P) have to reach a set of hosts through the perimeter firewall, and that set depends on three things: the inference provider, the settings, and the features that are turned on. Foundry inference goes to `<resource>.services.ai.azure.com` by default, and Bedrock inference goes to `bedrock-runtime.<region>.amazonaws.com`.

The engineer should start from the company's own setup. The **Egress** section of the in-app configuration window computes an allowlist from the current settings, and hosts for cases such as optional features or in-app AWS sign-in are then added where they apply.